To change what the scheduled Slack brief does in Anthropic's daily-brief quickstart, a user has two routes: make the edit in the Console, or use the script `scripts/seed-preferences.sh`. An edit takes effect on the following run, because the Claude Managed Agents agent reads these settings each time a run begins. Editing belongs to the user alone, since the agent cannot alter the document that holds them, its preferences file.